# Worked example: ten MUSTs, two checks

Dana sponsors an accepted Model Context Protocol (MCP) Standards Track SEP that adds input validation rules which a peer can observe. The author asks her to mark it `Final`. SEP-2484 (created 2026-03-27) defines what she has to confirm first.

**Why the question lands on Dana.** The duty to ensure that a conformance test exists belongs to the sponsor. SEP-2484 saw it as a small addition with a clear owner, because a sponsor already manages status transitions, tracks the reference implementation and shepherds the proposal through review. The author may still be the person who writes the test.

**First pass: counting rows.** The traceability file, `sep-NNNN.yaml`, ties requirements to tests. Dana counts ten MUST statements, finds no other normative statements and sees ten rows. This is the bar that makes coverage auditable. Nobody has to argue again over whether one check is enough, because sufficiency means that every normative statement appears as a check or as a documented exclusion.

**Second pass: reading the gaps.** Only two rows are checks, and eight are exclusions. SEP-2484 treats that ratio as a signal with two readings. If the SEP is really difficult to test, the linked tracking issues will give the reasons. If they do not, the author probably stopped too soon. Dana finds that most exclusions describe observable behavior and link no issue, so she pushes back.

**A side question.** The author wonders whether a validation feature needs an extra security suite. SEP-2484 mandates no security-specific coverage beyond what the SEP's MUSTs require. Checks on input validation, like those on auth flows and transport security, are still useful because they catch regressions.